A voice-note organizer sends each transcript to the Claude API in a single call, waits for the whole reply, and then tries to save a short label of what Claude was reasoning about. The labels never show up. The developer had set `display` to `"titles"` in the `thinking` parameter, which asks for thinking titles, a beta feature that shows what Claude is working on. Only streaming requests get those titles, so a call that waits for the complete response receives none. Switching the call to streaming is the first fix. The second is to let the label be optional in the app's data model, because even on a stream not every thinking block (a content block for Claude's reasoning) gets a title. A block without one is expected and needs no retry.